Partway through signing up his architecture studio for a Claude Team plan, Devendra has his tax number ready on a sticky note and cannot find anywhere to type it. He suspects that he skipped a screen.

The Tax or VAT ID field in Claude Team plan signup is conditional, so it is not there from the beginning. It shows up after the address information has been entered, and only when that address is eligible for tax purposes. Devendra should fill in the studio's address first and then look for the field. If the address is eligible, the field appears and he can enter the ID. If the address isn't eligible, the field does not appear. The field is optional in any case, so an ID is not a required part of the signup form.